**Node.js 18.14+ or Python 3.10+: which tool sets these minimums?**

Node.js 18.14 and Python 3.10 are the oldest runtime versions that a developer can bring to the Claude Agent SDK quickstart. Someone writing the agent in TypeScript needs Node.js 18.14 or later, while someone writing it in Python needs Python 3.10 or later. Whichever language is picked, an Anthropic account is also required to follow the quickstart and run the autonomous agent that it builds.